While describing a new optical filter, a scientist mentions that he presented it at a conference in Boston eight months ago. The company's patent counsel needs that detail to stand out from the rest of the review.

The `invention-intake` skill in Anthropic's ip-legal plugin, part of the anthropics/claude-for-legal repository, tells Claude to put a **time-sensitive** flag at the top of its output in two cases. The first is a US disclosure within the past year. The second is any public disclosure where foreign rights are in scope.

The skill gives its reasons for urgency: the one-year US bar runs, and foreign rights are lost at first public disclosure. The Boston talk falls within a year, so the screen run with `/ip-legal:invention-intake` would carry the flag at the top.